The change-request skill in Anthropic's Operations plugin (from the anthropics/knowledge-work-plugins repository) names four situations in which it should be used. The first is proposing a system or process change that needs approval. The second is preparing a change record for review by a CAB, meaning a change advisory board. The third is documenting risk and rollback steps ahead of a deployment, and the fourth is planning how to communicate with stakeholders about a rollout.